Finished events survive a dropped connection in Claude Managed Agents (beta); preview events do not. Any buffered event emitted while the client was offline can be read back from history. `event_start` and `event_delta`, which preview text during generation, live on the SSE (Server-Sent Events) stream alone, so neither `GET /v1/sessions/{id}/events` nor a thread's event history ever contains them. To recover, open a new stream, fetch history alongside it and skip duplicate event IDs. That procedure is the consolidation pattern.